The context message is where the reference agents in anthropics/commerce-agents put everything that varies per request. Once per turn, the role's `build_dynamic_context(...)` renders the text and `context_message(...)` wraps it as a system-role message. The turn loop then appends it to `messages` after the user's message, and it stays there. Time inside it is rendered only to the hour, through `context_clock`. Models before 5.5 get the same text in a different place, as a second system block.